An IT analyst at a logistics company has the identifier of one Claude session from a colleague's ticket. To find its details, she wrote a script that pages through every session in the organization until the ID turns up, which is slow and wasteful.

The Claude Compliance API has a direct lookup for this. `GET /v1/compliance/apps/sessions/local/{local_session_id}` retrieves one local session, the record of a session that ran in a product such as Claude Code or Cowork. The ID goes into the URL as the string path parameter `local_session_id`, so she needs no loop:

```bash
curl https://api.anthropic.com/v1/compliance/apps/sessions/local/$LOCAL_SESSION_ID \
    -H 'anthropic-version: 2026-10-21' \
    -H "Authorization: Bearer $ANTHROPIC_COMPLIANCE_API_KEY"
```

She sets `LOCAL_SESSION_ID` to the value from the ticket. If every inference call in that session has aged out under retention, the response is 404.